Claude Duet, Anthropic's proactive agent, left research preview on December 10, 2026. Anthropic announced the change in a changelog entry titled "Claude Duet is out of research preview," which also stated that there was no waitlist. The product is an agent that checks connected tools, such as email and calendar, and takes on tasks before being asked.